A furniture retailer's product-copy generator reads its Claude credentials from the environment with one line of Java. The retailer then issues a new key that is not scoped to one workspace, so the client has to send an extra header. The developer assumes this means giving up environment lookup and passing the key by hand.

Both can be kept. In the Anthropic Java SDK, `fromEnv()` is also available on the client builder, so environment credentials and a custom header fit in the same chain:

```java
AnthropicClient client = AnthropicOkHttpClient.builder()
    .fromEnv()
    .putHeader("anthropic-workspace-id", "wrkspc_...")
    .build();
```

Here `.fromEnv()` supplies the credentials, `.putHeader(...)` adds the `anthropic-workspace-id` header, and `.build()` produces the `AnthropicClient`. The retailer's real workspace id goes where `wrkspc_...` stands, and the key itself stays out of the code.